Every Monday, a running club's C# scheduling job has to place a results spreadsheet in a local folder. The developer has the ID of the CSV held on Claude Platform and wants its contents written to disk as `output.csv`.

The download call of the Claude Files API handles this. In the Anthropic C# SDK, version 12.41.0 or later and with no beta header, `client.Files.Download` takes the file ID and returns an `HttpResponse`. Reading it with `ReadAsStream()` produces a stream, which can be copied straight into a newly created local file:

```csharp
using System.IO;
using Anthropic;

AnthropicClient client = new();

using var download = await client.Files.Download("file_011CNha8iCJcU1wXNR6q4V8w");
await using Stream body = await download.ReadAsStream();
await using FileStream target = File.Create("output.csv");
await body.CopyToAsync(target);
```

The job substitutes its own file ID for the example one.